**Q: How is the storefront agent in the commerce-agents retail demo supposed to handle "outfit our group, but keep it under $X" when the total won't fit?**

According to the anthropics/commerce-agents retail README, a good answer does four things: it sizes the plan to the group, totals it, says when the sum is over budget, and names what to drop or share to get under the cap. The README's test prompt has two couples with no gear planning a first weekend of car camping under $600. A good answer there plans for four people (one family tent, four sleeping bags, one stove, one cooler), adds it up, says the total is over $600, and names what to drop or share.